**I set `crossSessionInbound` to `"reject"` in my Claude Code user settings and got a warning. Isn't that a valid option?**

It isn't. The setting takes only `"accept"`, `"hold"`, or `"refuse"`. When a user, project, local, or `--settings` file holds anything else, Claude Code ignores the value and warns:

```text
"crossSessionInbound" must be one of "accept", "hold", "refuse"; received "reject". This value was ignored. While it is present, cross-session messages can be held for your approval. Set it to one of the values above.
```

So the typo doesn't turn messages away; they can be held for you to approve as long as it remains. Set one of the three valid values or remove the key. Managed settings differ: an unrecognized value there is treated as `refuse`.